Kwame woke up to find that a payments outage had been assigned to him overnight, yet his phone never rang. His manager asks him to work out why.

The place to look in PagerDuty is his notification rules, at `GET/POST /users/{id}/notification_rules`. These are ordered rules of the form: after N minutes, notify via contact method X at urgency Y. The pagerduty-api skill reference in Anthropic's claude-tag-plugins repository calls them the ground truth for "why didn't I get paged." Kwame can read the list and check whether any rule at the incident's urgency uses his phone, and after how many minutes.

The contact methods themselves, which are phone, SMS, email and push, live at a separate path:

```
GET /users/{id}/notification_rules
GET /users/{id}/contact_methods
```

Both paths also accept POST.